**Exact matching of MCP Inspector redirect URIs**

MCP Inspector redirect URIs must match the registration at the authorization server exactly. Two addresses that reach the same listener can still count as different URIs:

```
http://localhost:6276/...
http://127.0.0.1:6276/...
```

An authorization server treats these as distinct, so registering one does not cover the other. The host form that the Inspector sends has to be the host form that was registered.